A Claude Code status line script behind a Claude apps gateway can receive a spend limit percentage with no dollar amounts beside it, since the percentage arrives first. The late fields in `rate_limits.spend_limit` are `used_usd`, `limit_usd`, and `period`; give each one a fallback. On versions earlier than v2.1.295 they never appeared while `CLAUDE_CODE_DISABLE_NONESSENTIAL_TRAFFIC` was set, as that variable switched off the request for them.

```bash
input=$(cat)
USED=$(echo "$input" | jq -r '.rate_limits.spend_limit.used_usd // empty')
LIMIT=$(echo "$input" | jq -r '.rate_limits.spend_limit.limit_usd // empty')
PERIOD=$(echo "$input" | jq -r '.rate_limits.spend_limit.period // empty')
```